**The Google Cloud region list in Connect storage**

The **Google Cloud region** list, found in the Claude Console's **Connect storage** dialog, shows every region that a customer-owned Google Cloud Storage bucket may use with Enterprise Frontier Safeguards (beta). Any entry is allowed. Anthropic's recommendation is `us-east5`, since that is where Anthropic reads from and writes to the bucket. Picking a different entry can affect what you pay for network transfer.